**Case study: a report-writing team of agents under one Managed Agents cap**

A publisher built a multiagent setup on Claude Managed Agents: a coordinating agent, a roster of agents it delegates to, and an advisor. The team wanted a session budget, a hard cap on list cost, meaning usage priced at public list rates.

The first budgeted create call returned a 400. One roster agent used a model without a list price, and a budget cannot be applied when the agent, any roster agent or the advisor's model is unpriced. The team switched that agent to a priced model, and the create succeeded. They noted the related runtime rule: if an unpriced model enters a budgeted session's usage, budget changes are rejected, and resuming requires removing the budget permanently.

Next they looked for a way to give the research thread a smaller allowance than the drafting thread. None exists. All threads spend from one session budget, each priced at the model that serves it, and each pauses on its own.

On the first full run, three threads were running as the total neared the cap, and the session ended up above it. The check happens before each model request, so a request that crosses the cap still finishes, allowing up to one extra request per running thread. Async tools would have widened the gap, because scripts and calls open at the cap can continue.

The session also showed `requires_action` while the research thread sat at `budget_reached`. The drafting thread had a pending tool ask, which takes priority over the cap in session-level reporting. The client answered it normally, as the budget never blocks events that settle work in progress.